**Collecting an agent's whole history without paging code**

An agent that has been edited many times in Claude Managed Agents (beta) has a long history, and the API returns it in pages. Python developers don't need to request those pages one by one, because the SDK can retrieve them all during iteration. The example below builds a mapping from each version to the time it was updated. The call that supplies the entries is `client.beta.agents.versions.list`.

```python
history = {}
for entry in client.beta.agents.versions.list(agent.id):
    history[entry.version] = entry.updated_at.isoformat()
```